A legal-research startup calls several Claude models, among them `claude-opus-5` and `claude-haiku-4-5-20251001`. Some features make single requests and others run long agent sessions. The team is also weighing a move to AWS or Google Cloud and wants one way to trace everything without writing wrappers.

OpenTelemetry API tracing covers this spread. The Claude API can emit a span for each model request and each tool use that it runs, with no code changes, once a *destination* (an observability platform's OTLP endpoint plus authentication) is added.

It is available on all models, for both the Messages API and Managed Agents. It is stable on three platforms:

- The Claude API
- Claude Platform on AWS
- Claude Models on Google Cloud (Anthropic managed)

Switching models or choosing among these platforms therefore keeps tracing available, and the startup's agent sessions qualify along with its plain requests.